Shutting down a command-line worker for a self-hosted Claude Managed Agents environment takes a standard process signal. Send SIGINT or SIGTERM, and the process ends cleanly once its in-flight work has been drained rather than quitting immediately. This handling is built into the beta worker of the `ant` CLI, the one launched as `ant beta:worker poll`.